**Confirming which proxy Claude Desktop on 3P is using**

To learn which proxy the agent (the Claude Code engine behind sessions) received from Claude Desktop on 3P (third-party inference), search for a line like `Resolved system proxy for Code sessions: http://proxy.example.com:8080`. It is written on the first handoff and on each change. Whether a proxy key is pinned shows at startup, as `[egress-proxy] pinned to fixed proxy at proxy.example.com:8080; OS proxy settings ignored`, or with `pinned to PAC script at …` when the pin is a proxy auto-configuration script. Both kinds of line are in `main.log` in the app's logs directory.